**I scanned a five-page handwritten letter into five PNGs. Does Claude need a separate API call for each page, with me stitching the answers together afterward?**

No. One request to the Claude API can carry all five images, each as its own `image` content block in the `user` message, and Claude analyzes them jointly. A sequence such as the pages of a document is one of the standard uses for multi-image requests, along with comparing pictures and asking how they differ. Put a short text label such as `Image 1:` in front of each page so that your prompt can point at a particular one, and ask your question after the last image.